**Picking a winner between two configurations**

A developer rewrites a system prompt for a Claude API app, and the new version edges out the old one on the eval. That lead counts only if it is at least as large as the amount by which scores move between identical runs; a smaller gap means nothing. A single trial cannot show that movement. The runner therefore needs repeated trials, called reps, and each reported figure needs an interval beside it.